In Chain 4 of Anthropic's Claude for Manufacturing plugin, `breakdown-diagnosis` and `daily-production-report` stand in a producer-consumer relationship, where one skill's output is the other's input. An equivalent pairing exists outside the named chains. There, `design-space-explore` is the producer, and the consumer that takes from it directly, without belonging to any named chain, is `trade-study-report`, the skill that turns design options into a scored comparison and a decision memo.